# Architecture brief: a spend-tracking product for many Claude customers

A vendor that shows customers their Claude spend can build on the Usage and Cost Analytics API, now in beta. It exposes an organization's historical token usage and cost programmatically, and spend can be attributed to a workspace, API key, model, service tier, or the user or service account behind each request.

**One client.** Claude Console and Claude Enterprise organizations share endpoints, parameters and response fields, so the product needs a single integration. A chargeback screen that splits cost and tokens by claude.ai project and project tag belongs with the Claude Enterprise customers.

**Several credential types.** The connection form has to branch on where the customer's organization lives. Enterprise customers supply a key scoped `read:analytics`. Console customers supply a Console Admin API key or another Admin API credential, such as an `org:admin` access token. Customers on Claude Models on Google Cloud (Anthropic managed) or Claude Platform on AWS use the credentials of that platform.

**Key handling.** An Admin API key given to the collecting service should be dedicated to it, held in a secrets manager and rotated regularly. Choosing a key expiration at the time a Console Admin API key is created enforces the rotation. A Console organization can skip the long-lived key by using a Workload Identity Federation rule with the `org:admin` scope, which gives the service short-lived tokens.

**Self-identification.** The product names itself in each request, which helps Anthropic understand usage patterns:

```text
User-Agent: YourApp/1.0.0 (https://yourapp.com)
```